**Q: Can I script pooled group budgets through the Admin API? We have a lot of groups on Claude Enterprise and I'd like to automate it.**

Not during the beta. Pooled group budgets, the shared monthly amounts that all members of a group draw from, aren't available through the Admin API. On Claude Enterprise plans they can only be managed in Organization settings.

To set or change one, go to Organization settings > Usage, open the "By group/tier" tab under Spend limits, and select "Edit limits" from the group's row menu. If this beta limitation affects your rollout, you can share feedback on the beta with your Anthropic account team.